Sometimes an `availableModels` allowlist in a Claude apps gateway policy lets through a model or version you want excluded. Two keys narrow it, so the excluded model disappears from `/v1/models` and calls to `/v1/messages` for it are rejected with a `400`. Server-side blocking starts with Claude Code v2.1.299 on the gateway, while client-side blocking starts with v2.1.283; clients older than that disregard the keys. They are `deniedModels` and `availableModelsMatch`.